**How a Word file records removed and added text**

To mark "30" as removed and "60" as added, a Word document's XML uses two different wrappers and two different text elements. This fragment comes from Anthropic's docx skill in the claude-agent-sdk-demos repository:

```xml
<w:del><w:r><w:delText>30</w:delText></w:r></w:del><w:ins><w:r><w:t>60</w:t></w:r></w:ins>
```

The removed characters go in `<w:delText>` inside a `<w:r>` run, whereas added or ordinary characters go in `<w:t>`. The outer tags identify the tracked change: `<w:del>` for a deletion, `<w:ins>` for an insertion.